**Q: What setup does a Zoom App need before it can detect breakout room changes? Which package, and what goes in the config call?**

The example in the Zoom plugin for Claude (in the `anthropics/knowledge-work-plugins` repository) imports `zoomSdk` from `@zoom/appssdk` and calls `zoomSdk.config()` with three capabilities and `version: '0.16'`:

```javascript
import zoomSdk from '@zoom/appssdk';

await zoomSdk.config({
  capabilities: [
    'getMeetingUUID', 'getMeetingContext',
    'onBreakoutRoomChange'
  ],
  version: '0.16'
});
```

Each capability names a Zoom Apps SDK method or event that the breakout room examples use. `getMeetingUUID` returns the current room's UUID. `getMeetingContext` returns the context from which the examples read `parentUUID`, the original meeting's UUID. `onBreakoutRoomChange` is the event fired when a user moves between rooms.